**Q: I've just installed Claude on my Android phone, and my partner has it on an iPhone. I'm guessing the voice language setting lives in the same place for both of us?**

It does. In Claude for iOS and in Claude for Android, open Settings > Voice and dictation. From there, choose Language under Voice mode to set the language for talking with Claude, or Language under Dictation to set it for speaking your prompts. A Language option appears under each of the two headings, so go to the one for the feature you want to use. Anthropic gave these steps in its December 17, 2026 Claude changelog entry, which described voice mode and dictation in languages other than English as a beta on all plans.